Yuki, a technical writer, has prepared for two weeks away. Her own Slack channel with Claude Tag (Claude in Slack) has a pinned handoff message, and Claude has been told to answer questions from it. Her worry is that colleagues will message her directly, see only "Out of office", and wait.

The remaining step is a pointer. If she sets a Slack status or an out-of-office reply, it should send people to that channel, for example with a line such as "Away until the 14th; tag @Claude in my channel for status." A teammate who follows it can tag `@Claude` there and learn where a piece of work stands or who owns it, based on the handoff message, the channel's history, and channel memory. Keeping the channel public, unless the work needs to be private, lets teammates find it.